**One setting on my self-hosted Claude Managed Agents server takes several values. Can I reuse the YAML list syntax when I supply it as a `CMA_` environment variable?**

No, the two places use different forms. In the settings file, a list setting is a YAML list. In an environment variable, the same setting is one comma-separated string. With placeholder values `first` and `second`, the file form is:

```yaml
- first
- second
```

The variable's value is:

```
first,second
```

A variable overrides the file. On Docker Compose, keep a setting in the file if it belongs there, unless Anthropic's instructions say otherwise: when the file depends on that setting, a variable can make `docker compose up` fail and leave the server down.